**Q: I figured the MCP authorization spec applies the same way to my stdio server as to an HTTP one. Right?**

No. Authorization in the Model Context Protocol (MCP) is currently specified at the HTTP transport level, and the HTTP authorization spec does not directly apply to stdio. For that reason the MCP Authorization Interest Group has credentials for non-HTTP transports in its scope, covering patterns for stdio, WebSocket, and future transports. The topic also touches the Transports WG (Working Group), because changes to transports affect where credentials are carried. Questions about credential patterns for your stdio server fit in a thread in the `#auth-ig` Discord channel.